When someone using an Anthropic product gets an error saying that output was blocked under a content filtering policy, the explanation is filed with the Claude Help Center's privacy and legal material. The collection to open is named "Privacy and legal". The exact wording of the error, which also appears in the article's title, is "Output blocked by content filtering policy".